A QA lead sees a report in which every key business rule has a test attached, yet many of those tests never ran. She suspects the coverage is hollow.

The code-modernization plugin for Claude Code hit this in its JPetStore trial, a rebuild of a Java and JSP application as a REST API. The architecture review found two blockers, both designed out: an order confirmation that could not be safely replayed, and cart updates lost under parallel requests. In the scaffolded service, 35 tests ran and passed, and 56 more were pending or needed Docker. The independent check said NOT PROVEN, with 6 of 24 new comparisons with the old application differing. That run also showed the proof step counting skipped tests as covering a rule. It now flags five of the six critical rules as named only by tests that did not run.